Getting a Zoom App approved for the Zoom Marketplace calls for certain security headers on the server's responses, the Zoom plugin's quick start states. Its example server sends these four values:

```
Strict-Transport-Security: max-age=31536000
X-Content-Type-Options: nosniff
Content-Security-Policy: frame-ancestors 'self' zoom.us *.zoom.us
Referrer-Policy: same-origin
```

An Express middleware in the Hello World Zoom App's `server.js` sets each one with `res.setHeader` and then calls `next()`. A comment above that middleware labels them "OWASP security headers (required for Marketplace approval)".